The Step 2 Clinical Protocol Foundation subskill, part of the clinical-trial-protocol Claude Code skill in Anthropic's anthropics/healthcare repository, lists three required inputs. Two of them are waypoint files, the skill's term for files that carry results between steps:

- `waypoints/intervention_metadata.json`
- `waypoints/01_clinical_research_summary.json`

The third prerequisite is a protocol template, and at least one `.md` file of that kind is expected in the `assets/` directory.